Camera, microphone and, on newer Android versions, Bluetooth connect are the runtime permissions that a Zoom Video SDK Flutter app should ask for. Timing is part of the advice, because the request belongs ahead of SDK initialization or the session join. This recommendation is listed under "SDK initialization fails" in the Flutter troubleshooting guide that ships with the partner-built Zoom plugin for Claude.